Marta is the product owner for an insurer's customer portal. Automated incident reports reach her as pasted alert dumps, and she rewrites each one by hand before planning can use it.

Stage 6 (Maintain) of Anthropic's AI-native SDLC playbook removes that rewriting. The monitoring agent, which is Claude invoked by a detection script when a metric leaves its normal range, writes its finding as `intent.md` in the same format a person would use in Stage 1 (Plan). The finding then goes through the pipeline like any other work. The playbook's example has this outline:

```markdown
# Intent: status endpoint 5xx after release 4f2c9e1
Author: monitoring agent (status_5xx_rate, 3 sigma). Status: draft.
## Problem
## Proposed outcome
## Affected users and systems
## Constraints
## Action already taken
## Open questions
```

The author line tells Marta which metric fired, at what tier, and that the document is still a draft.